**Everyone on my team assumes a "boss model plus cheap workers" design always saves money on Claude. True?**

Not in Anthropic's measurements. That design is the orchestrator strategy: a frontier model runs the loop and delegates bulk work to lower-cost worker models. Delegation came out ahead in just two situations. The first was routine work with a long cost tail, measured on an easy slice of the BrowseComp benchmark using earlier models. The second was work too large for one context window, measured on an internal defect-search benchmark. If your workload matches neither description, Anthropic's results give you no evidence that adding workers will pay, so tune a single model's effort level before building the second tier.